Anthropic doesn't retain prompts and responses under Enterprise Frontier Safeguards (EFS), yet an encrypted copy of them still exists. It is delivered to a bucket that sits in the customer's cloud account. When Anthropic stores that copy instead, as happens for a workspace on Anthropic-managed storage, the workspace falls outside EFS. The November 23, 2026 beta launch of EFS named these encrypted copies Sealed Safety Data.